A wealth-management developer has a backlog of four requests from colleagues. One wants a spreadsheet whose cells calculate instead of holding pasted values. Another needs slides for the leadership meeting. A third asks how risky the holdings are, and the fourth is tired of producing the same report in several file types.

The Claude Cookbook notebook "Claude Skills for financial applications," dated October 15, 2025, covers each request with Claude's Excel, PowerPoint and PDF Skills in Python. It teaches how to:

- create Excel financial models with formulas and charts
- generate executive presentations from financial data
- build portfolio analysis tools with risk metrics
- automate multi-format reporting pipelines

The material is arranged as three use cases: financial dashboard creation, a portfolio analysis workflow and an automated reporting pipeline. The developer should complete Notebook 1, Introduction to Skills, before starting, since this notebook assumes it.